A row with `product: null` in the legacy Claude Enterprise usage report may describe sandbox or code-execution events, and its count should then be read differently. For those events the figure is a number of execution spans, not of HTTP requests. In other rows the same figure is the number of API requests in scope. The field is `requests`, typed as a number or null, in the Claude API's `GET /v1/organizations/analytics/usage_report`, an endpoint that needs a Claude Enterprise plan and the `read:analytics` scope.